**Q: Which system prompt text keeps Claude Sonnet 5.5 from adding bonus files and refactors? It finishes tasks fine, so I don't need anything about persistence.**

One paragraph covers it. Claude Sonnet 5.5 tends to add tests, docs, and small supporting files on coding tasks without being asked, and this instruction limits it to the explicit request:

```text
When the work the user asked for is done and checked, stop and report. Don't add features, tests, files, docs, or refactors that weren't asked for. If you think one would help, mention it at the end instead of doing it.
```

At `xhigh` and `max` effort, the paragraph reduces the unrequested additions and makes the changes smaller overall. It also asks the model to mention helpful extras at the end, so you can decide on them yourself.